The `"summarized"` value of the thinking `display` setting returns a summary of Claude's reasoning, but on Claude Opus 5.6 and Claude Sonnet 5.6 the Claude API doesn't stream that summary during the reasoning. The stream first goes through a period without text. The summary follows in `thinking_delta` events such as this one:

```sse
event: content_block_delta
data: {"type":"content_block_delta","index":0,"delta":{"type":"thinking_delta","thinking":"Compare both orders, then add tax."}}
```

There is no request setting that moves the summary earlier on these two models.